**Fixed the session, but the next one broke the same way**

*A Claude Managed Agents session went `idle` with `session.error` over a bad `web_fetch` setting. I updated that session's tools and it recovered. Then a fresh session hit the identical error. What did I miss?*

You missed the agent update. A session tools update repairs only the session you applied it to, while new sessions still get the invalid setting from the agent. The full recovery for an invalid `web_search` or `web_fetch` setting has three steps:

1. Send a session tools update with the corrected setting.
2. Update the agent itself, so that new sessions get the fix.
3. Send a new `user.message` to the repaired session, since it doesn't retry on its own.

Your second session needs steps 1 and 3 as well.